At a travel-booking startup, the agent has a catalog search that tells Claude which supplier tools match a trip. The search is slow, so the developer plans to reply "still searching" first and deliver the matches later, along with a summary sentence.

That plan doesn't work on the Claude Messages API when the tool can return `tool_reference` blocks. Async tools let a custom tool's call get a `status: "running"` result and further results afterwards, but a call that returns `tool_reference` blocks accepts one result only. The blocks also can't share a result with text, an image, or a document.

The pattern that avoids both 400 errors is to let the search finish and then answer the call with one final result, keeping other blocks out of it. Other calls in the conversation can stay async, and the wait tool stays in `tools`.